A clinic-scheduling agent has many tools, but only three come up in nearly every conversation. Its developer wants those three always visible and the rest available on request, without writing a loader.

The Claude API's tool search tool does this in a few lines of Python. Add its definition to `tools`, leave a small always-on set unchanged, and set `defer_loading` on everything else. `TOOLS` is the developer's existing list of tool definitions, and the names are his own:

```python
tool_search = {"type": "tool_search_tool_regex_20251119", "name": "tool_search_tool_regex"}
always_on = {"get_appointment", "book_slot", "cancel_slot"}

deferred_tools = [tool_search] + [
    ({**t, "defer_loading": True} if t["name"] not in always_on else t) for t in TOOLS
]
```

Passing `tools=deferred_tools` to `client.messages.create` renders only tool search and the three always-on tools into the prefix. Claude loads the others by name when needed, preserving the cache.